Supported models for fallback credit, the Claude Platform beta (header `fallback-credit-2026-07-01`) that bills a token-carrying retry of a refused request at cache read prices, span four families. Fable has `claude-fable-5`, `claude-fable-5-1` and `claude-fable-5-2`. Mythos has `claude-mythos-5-1` and `claude-mythos-5-2`. Opus has `claude-opus-5`, `claude-opus-5-5` and `claude-opus-5-6`. Sonnet has `claude-sonnet-5-5` and `claude-sonnet-5-6`. The cache read price differs by model.